The nested PID namespace in Anthropic Sandbox Runtime (srt) on Linux is created by the `apply-seccomp` binary around the user command. It ensures that the command cannot see or address any process running without the seccomp filter, namely bwrap's init, the shell wrapper and the socat helpers. Those unfiltered helpers are not reachable through `ptrace` or `/proc/N/mem`. For that reason the seccomp boundary stays intact whatever the value of `kernel.yama.ptrace_scope` is.